Before adding tracing to a Claude deployment on Microsoft's platform, a team has two questions: which models are covered, and which APIs? All models are covered. Among APIs, the Messages API alone is listed, so the traces to plan for are those of Messages API requests. That is the extent of OpenTelemetry tracing on Microsoft Foundry, where OpenTelemetry is the vendor-neutral standard that records each request as a trace of spans (steps).